**A pairing conversation about mismatched token counts**

Priya and Tomás are building an agent on the Claude API with `claude-opus-5-6` and task budgets, a beta feature (header `task-budgets-2026-03-13`) that gives Claude an advisory token allowance for an agentic loop.

**Tomás:** I want a dashboard gauge showing how much budget is left. Which response field has it?

**Priya:** None does. The countdown goes to the model alone. The `usage` object says nothing about `task_budget`, and the SDK has no accessor for it. What you can do is sum token usage over the requests in the loop.

**Tomás:** Will my sum equal Claude's countdown?

**Priya:** It might not. We send the full conversation history with every follow-up request. The countdown reflects tokens Claude has processed in the current loop, and resent tokens aren't what it measures.

**Tomás:** Then I could subtract my count after each request and put the result in `remaining`.

**Priya:** Look at the object first. `type` is always `"tokens"`. `total` is what Claude can spend across the loop on thinking, tool calls, tool results and output. `remaining` is optional, carries a remainder over from a prior request, and falls back to `total`. If we decrement it while also resending full history, Claude is told it has less than it really does. The countdown falls too fast and Claude finishes earlier than the budget allows.

**Tomás:** So when would we pass our own number?

**Priya:** When carrying a budget across compaction. For our ordinary loop, we pick a generous `total` and let Claude regulate itself against the countdown, without mirroring it on our side:

```json
{ "task_budget": { "type": "tokens", "total": 100000 } }
```